**Retrospective: what our MCP tunnel removal plan missed (Claude Enterprise, Docker Compose)**

We planned to remove a Claude Enterprise MCP tunnel served by Docker Compose installs on three hosts. A read-through before the work found five gaps.

**No Owner was booked.** The claude.ai steps need an Owner or Primary Owner, and the first of them precedes all shell work: removing each custom connector that points at the tunnel domain, under **Organization settings > Connectors** (https://claude.ai/admin-settings/connectors).

**The plan covered one host.** Stopping the stack and deleting credentials are done on every install, with that install's own cluster context, name and directory. For Docker Compose, commands run in the install's deployment directory. A Helm install would use `values.yaml` and the name `mcp-tunnel`, or its own install name where that differs.

**Extra Compose projects were ignored.** Our stop command was right:

```bash
docker compose stop tunnel-client && docker compose down
```

But we hadn't planned to run `docker compose ls -a`. Each other project it shows from the same directory gets the command again, with `-p <name>` following both occurrences of `docker compose`.

**Scheduled renewals stayed in place.** Any daily renewal of an install comes off the host's schedule during the stop step.

**Credential deletion was vague.** The draft said "delete data". It now comes after archiving and gives the full path, which protects other directories named `data`:

```bash
sudo rm -r /path/to/mcp-tunnel/data
```

The purpose is to keep a new install from using the same certificate authority (CA) again. We also added a final line: when no install uses the CA, delete any backup of these credentials.